Authoring a skill for Claude Platform involves arranging a folder structure, writing in the `SKILL.md` format and understanding how the skill is loaded. Those are properties of Agent Skills. Working with skills through an API is a different task, and for that Claude Platform offers the Skills API, whose path is `/v1/skills`.